**How much client code can vaults and credentials share?**

A developer writing a client for Claude Managed Agents (beta) can model vaults (Anthropic-managed containers for secrets) and credentials (the individual secrets inside them) with one common set of six actions: creating, listing, getting, updating, deleting and archiving. The sets differ in one place. Credentials additionally support validating an MCP OAuth credential, so the credential side of the client needs a seventh call, McpOauthValidate.